A university lab technician named Tomás wants to put on a weekend hackathon for people nearby who build with Claude. He has the energy for it but no budget, no prepared material and only a small mailing list.

Those gaps match what Anthropic covers for Claude Community Ambassadors, the local organizers in its Ambassadors program. Ambassadors host meetups, workshops and hackathons that bring builders in their city together. For these events Anthropic covers four things: event funding, ready-to-use content, swag, and promotion through Anthropic's channels. Gatherings of this kind are called Claude Community Events, and Ambassadors host them globally. If Tomás applied and became an Ambassador, his hackathon would be one of the event formats that the program supports, with the funding, content and promotion coming from Anthropic.